Two messages go out in quick succession, both already drawn on screen, and then `user.message` events arrive on the Claude Managed Agents stream. Which local message does each event belong to? The application has to work that out, typically in one of two ways. It can use what `events.send()` returned, or it can pair messages and events by FIFO (first in, first out) ordering. The linking step exists because the server, not the client, assigns `event.id`.